# Worked example: an empty search in the Claude Code classifier log

Priya runs Claude Code v2.1.302 and has set `CLAUDE_CODE_AUTO_MODE_MODEL` to `claude-sonnet-4-6`. She wants the auto mode classifier, the model that reviews Claude's actions, to be Claude Sonnet 4.6 rather than the default, Claude Sonnet 5. To confirm the change, she starts a logged session:

```bash
claude --permission-mode auto --debug-file classifier-debug.log
```

She has Claude run `curl https://example.com` so that there is a command to review, then searches the log for `classifier_request_started`. Her model after `model=` would confirm that the variable took effect, but the search finds no line at all.

**First session.** At the Claude Code prompt, `/status` shows `Auto mode server` as `Enabled`. The server is set to review this session's calls, and classifier requests go out only for calls outside its review. Her model going unused here is expected, so there is nothing to fix.

**Second session.** On another setup, the search is also empty, but `/status` shows `Disabled`. This result means the check hasn't tested her model yet. She confirms that the permission mode is auto, then finds a permission rule that matches `curl` and removes it. She runs the check again with the sandbox off. This time `classifier_request_started` appears with her model after `model=`.

One other result would also have needed no action. If the debug log had reported an Anthropic-configured classifier model, that model would have checked her actions in place of the one she set.